**`assume_role` on `mantle` upstreams (Claude Code 2.1.318)**

`assume_role` is an option that Claude Code 2.1.318 added to the `mantle` upstreams of the Claude apps gateway. The changelog for Anthropic's agentic coding tool names two uses for it. One is taking on a role that belongs to another AWS account. The other is per-developer AWS cost attribution, meaning that AWS costs are assigned to individual developers.